During a newsroom's internal hackathon, the organizer asks a developer for a live counter of how many reporters have tried Claude so far today, refreshed every few minutes.

The Claude Enterprise Analytics API, available to Claude Enterprise organizations, can supply the figure afterward but not live. Its engagement and adoption endpoints (user activity, summaries, projects, skills, connectors) each return a per-day snapshot for the date that the request specifies. A day's data is typically available by about 13:00–13:30 UTC on the following day. For a Thursday event, that means Friday at around that time. Earlier on Friday, the most recent available day is usually 2 days before the current UTC date, which is Wednesday.

The developer can plan a Friday afternoon (UTC) recap in place of the counter. The time is typical and not promised, since data arrives later when an upstream pipeline runs late.